# Design note: how growth commands reuse skills in the Claude Small Business plugin

The Claude Small Business plugin (Pro, Max, Ultra, Team and Enterprise plans; Claude on the web or desktop app) contains single-task skills and also commands that run a few of those skills in sequence, asking for the owner's decision between steps. Three growth commands show how the same parts recombine.

| Command | Skills it runs | Outcome |
|---|---|---|
| `/grow-pipeline` | `lead-finder`, `outreach-composer`, `crm-autopilot` | New prospects, outreach in the owner's voice, every touch logged in the CRM |
| `/reactivate` | `review-reputation`, `outreach-composer`, `crm-autopilot` | Customers who stopped buying, with a personal win-back draft for each |
| `/marketing-monday` | `growth-pulse`, `review-reputation` | One page on what's working, what customers say and what competitors changed |

The first two commands differ only in their opening skill. In `/grow-pipeline` it is `lead-finder`, which looks for prospects similar to the business's best customers and names the right person to contact at each. In `/reactivate` it is `review-reputation`, whose duties include spotting customers who have gone quiet.

Both commands include the same writer. The `outreach-composer` skill produces outreach and follow-up emails that sound like the owner and are personalized to each prospect. Its tools are Apollo or Clay, Gmail or Microsoft 365, HubSpot and Intuit Mailchimp.

`/marketing-monday` shares `review-reputation` with `/reactivate` but pairs it with `growth-pulse`, and its product is a start-of-week growth page. An owner who wants a briefing runs `/marketing-monday`; one who wants messages to lapsed customers runs `/reactivate`.